**Q: I've told the Small Business plugin I only want HTML pages. Can I count on never being handed a Word file again?**

Not in every case. The document format file in Anthropic's Small Business plugin has an override rule, which it states this way: "preference decides the courtesy copy; a genuine external requirement is never optional."

A courtesy copy is a file that existed purely as a convenience format, and a stated preference for HTML removes only those. It never removes a file that the mechanism requires. If a document is being routed through DocuSign for e-signature, for example, an actual document has to be attached, so it is produced even under an HTML-only preference.